Copying a lawyer on business advice does not make it privileged, and facts themselves are not privileged even though communications about them can be. Those two situations, along with documents involving no attorney, messages copied to a third party clearly outside privilege (breaking confidentiality), and attachments that are non-privileged on their own, are the clear cases for a ❌ "not privileged" assessment. A close version, such as a possible agent or a CC that may be a real legal request, is flagged as uncertain instead. Anthropic's privilege-log-review skill, in the claude-for-legal litigation-legal plugin, draws this line.